**`errorCode`, `ErrorCode()` and the other SDK accessors**

`error_code` is the Anthropic SDK's name for the code of a linked billing error (Claude Platform OAuth, beta), and several languages spell it differently:

| Language | Accessor |
| --- | --- |
| TypeScript | `errorCode` |
| C# | `ErrorCode` |
| Go | `ErrorCode()` |
| Java | `errorCode()` |
| PHP | `getErrorCode()` |

Catch the error class that corresponds to the HTTP status first, then read the code from it. Be aware that `linked_organization_billing_unavailable` can also be delivered inside a streamed reply.